When startup time, rebuffer ratio, error rate, bitrate or video-start-failures shift, the question is why that video quality-of-experience (QoE) metric moved. The Bitmovin plugin for Claude has a skill that looks for the root cause by using the Bitmovin Observability MCP, and it is listed in the Claude marketplace as `bitmovin-observability-root-cause-analysis`.